Noor, a paralegal, messages her firm's administrator: she still belongs to the firm's organization on its Claude Team plan, yet she can't use Claude. The administrator recalls shuffling people around yesterday and getting interrupted midway.

Noor was left on "No seat assigned," the tier option that temporarily removes a user from a seat without removing them from the organization. Members in this state remain part of the organization but can't use Claude until they are reassigned a seat. They also do not count toward the organization's seat limit.

To restore her access, an Admin or above opens Organization settings > Members, finds Noor, clicks the dropdown under Tier and selects "Standard" or "Premium." The dropdown lists only the seat types that the plan already owns.